Switching a Claude Managed Agents agent to a different model can drop its effort level: with a new model `id` and no level given, the agent takes the new model's default. Resending the same `id` behaves differently and leaves the stored level untouched. Everything else in a supplied `model` object is replaced on `POST /v1/agents/{id}`, and the one field with this special handling is `effort`.

To move an agent to `claude-opus-5-6` at a chosen level, state it:

```json
{"model": {"id": "claude-opus-5-6", "effort": "high"}}
```